**I want my internal Claude agent benchmark priced the same way as Anthropic's SWE-bench Pro runs. What's the accounting rule?**

Price each request the way a customer's organization is metered with prompt caching, splitting it into two parts. The prior prompt counts as a cache read, and the tokens that are new in the request count as a 5-minute cache write.

Anthropic took the token counts from the runs' own usage records and checked the outcome against a customer ledger. Cache-read prices differ by model, so apply the rate for the model that you ran. One exception to know about: for Claude Fable 5.2, Anthropic applied this metering to each attempt's token totals instead of request by request, so those costs are estimates.